A lawyer finishes reading a triage of a marketing team's AI request and wants clear options for what to do now, while keeping the decision herself. The use-case-triage skill of the ai-governance-legal plugin, in Anthropic's claude-for-legal repository, tells Claude to close with a next-steps decision tree, a set of branching options defined in the `## Outputs` section of the plugin's CLAUDE.md. There are five default branches: draft the X, escalate, get more facts, watch and wait, and something else. Claude is told to tailor them to what the triage just produced, since the defaults are "a starting point, not a lock-in." The division of labor is stated directly: "The tree is the output; the lawyer picks."